**Code review: tool handling in a Claude API calendar agent (Python SDK)**

The submitted code handles a response from `client.messages.create` with `claude-opus-5-6` and two tools, `create_calendar_event` and `list_calendar_events`. `run_tool` is the author's own dispatch function.

```python
call = next(b for b in response.content if b.type == "tool_use")
result = run_tool(call.name, call.input)
messages.append({"role": "assistant", "content": response.content})
messages.append({"role": "user", "content": [{
    "type": "tool_result",
    "tool_use_id": call.id,
    "content": json.dumps(result),
}]})
```

**Comment 1: check `stop_reason` first.** A request for a tool comes with `stop_reason: "tool_use"` and a `tool_use` block giving the name, a unique `id` and the structured `input`. This code assumes such a block exists. Guard it with `while response.stop_reason == "tool_use":`.

**Comment 2: only one call is answered.** `next(...)` picks the first `tool_use` block and drops the rest. To support parallel calls, loop over every block in `response.content`, run each requested tool by its name, gather the `tool_result` blocks in a list, and send that list as one user message.

**Comment 3: failures are unhandled.** If `run_tool` raises, the process dies. Catch the exception and return `str(exc)` as the content with `"is_error": True`, which lets Claude correct its input and retry, ask the user a question, or describe the limitation.

**Summary.** Measured against the five parts of the tool-use protocol, the patch reads a `tool_use` block, builds a `tool_result` block and matches `tool_use_id` properly. It lacks `stop_reason` checking and `is_error` signaling, and it needs the loop from comment 2 before merging.